Admin → Users is where an organization owner in Claude for Government can assign themselves a seat, which is required for sending messages to Claude. When an owner with no seat views their own profile on the Account tab, the page links straight to Admin → Users. The shortcut is useful because ownership alone does not include a seat.